Clicks, keystrokes and screenshots requested by Claude happen on the developer's own container or virtual machine, and the developer's code performs them. That code walks through all of a response's `tool_use` blocks in sequence and passes each block's `input` to the matching action. To find the match under the computer use toolset `computer_toolset_20260801`, it dispatches on two fields combined: `name`, which identifies the member tool, and `toolset_name`.